# Matchers on `SubagentStart` and `SubagentStop` in Claude Code

The `matcher` on a `SubagentStart` or `SubagentStop` hook filters by agent type name, and both events use the same values. Built-in agents are matched by their agent name, such as `general-purpose`, `Explore`, or `Plan`. A custom subagent is matched by the `name` field in its frontmatter, not by its filename. Subagents shipped by a plugin use a plugin-scoped identifier such as `my-plugin:reviewer` instead.

```json
{
  "hooks": {
    "SubagentStart": [
      {
        "matcher": "Explore",
        "hooks": [
          { "type": "command", "command": "/path/to/script.sh" }
        ]
      }
    ]
  }
}
```